**Half of my test cases have no "correct answer." Can they still go in the eval?** We're testing a Claude app that drafts outreach emails, and I assumed every case needs a gold answer in its `expected` field.

They can go in. Most cases in an eval for a Claude-powered application carry an `expected` field next to the input, but that field isn't always a ground-truth answer. Its contents depend on how the case is graded. A drafted email has no single right output, so writing a gold version just to fill the slot gets the order backwards. Choose the grading method first, such as a rubric read by a judge model or a comparison against a baseline output. Then let `expected` hold whatever that grader needs in order to do its job.